**Will switching to an explicit `bill_to: "self"` get me past `linked_billing_required`?**

It won't, because that setting is one of the two things that trigger the error. The Claude API returns `linked_billing_required` when Anthropic has limited an organization to billing customers and that organization tries to pay for a request itself. Omitting `billing_policy` counts as paying yourself, and so does setting `bill_to` to `"self"`. Such an organization must bill the customer through Linked billing, a beta feature of Claude Platform OAuth. Put the ID of the user profile that holds the customer's connection in the `anthropic-user-profile-id` header, add the `user-profiles-billing-2026-10-01` beta header, and set `billing_policy` to `{"type": "billing_policy", "bill_to": "user_profile"}`.